**`ClientBuilder::from_env()`: where a cloud platform client begins in Rust**

`ClientBuilder::from_env()` is one of two constructors in the Claude API Rust SDK (the beta `anthropic` crate) that locate default cloud credentials. Each platform's client under `anthropic::platforms` offers it, along with `Client::from_env()`, and both find the default AWS or Google credentials. The builder form lets settings such as a region be chained before `build()`:

```rust
let client = anthropic::platforms::bedrock_mantle::ClientBuilder::from_env()
    .region("us-east-1")
    .build()?;
```

A third constructor, `Client::builder()`, looks similar but searches for no credentials at all, so it is the wrong starting point when the defaults are wanted.